A fulfilment company already runs its daily work on Mintsoft, and its systems analyst, Gwen, has been asked to add a new shipping API without replacing that platform. Her question is whether Claude has any reference for making the two work together.

The Voila API plugin in the Claude plugin marketplace documents third-party integrations with platforms like Sorted, Peoplevox, Mintsoft, Veeqo and JD. Third-party integrations are one of the nine categories of endpoint documentation that the plugin includes. Mintsoft is on the named list, and the plugin's listing even offers a prompt for Gwen's case: "Help me integrate Voila with Mintsoft". She installs the plugin and asks Claude exactly that. A colleague whose client works with Sorted, Peoplevox, Veeqo or JD can ask about that platform in the same way.